Wen works on a scheduling app at a company whose Claude organization has the HIPAA configuration applied. She uses the GitHub command-line tool daily and hoped to link it to Claude so that long refactors could run remotely while she does other work.

The terminal route is closed to her. In Claude Code, `/web-setup` is the command that sends a GitHub CLI (`gh`) token to a claude.ai account for cloud sessions, and users in an organization with the HIPAA configuration applied can't use it.

Claude Code cloud sessions themselves, which run Claude Code on cloud infrastructure, may still be possible. An Owner can turn them on once the unified HIPAA configuration is applied. Wen's next step is to ask an Owner two questions: whether the unified HIPAA configuration is applied, and whether cloud sessions have been turned on.